**Timeline of a multi-segment video under the QuickDesign CLI skill**

The QuickDesign CLI skill (`quickdesign`, in the anthropics/claude-plugins-community repository) has Claude build longer videos from several segments. Rule 9 of the skill fixes the order of events.

**Step 1: plan.** Claude presents a plan summary and the user approves it.

**Step 2: one segment.** Claude renders segment 1 and nothing else.

**Step 3: review.** Claude posts the video URL of segment 1 in the chat and calls the `AskUserQuestion` tool with three options:
- "Looks good — render Segs 2..N", recommended if segment 1 is clean
- "Re-render Seg 1", which adjusts the prompt, reference or duration
- "Cancel the multi-segment plan"

**Step 4: fan-out.** Segments 2..N are rendered in parallel, using the audio extracted from segment 1, only after the user picks "Looks good".

The pause at step 3 exists because of voice continuity. The audio of segment 1 is passed to every later segment through `--reference-audio`, so the later segments inherit its defects. The skill names four: a wrong voice, a wrong avatar identity, a mispronounced word and off-brand framing.

A cost example backs the rule. Four segments at about 250 credits each come to about 1,000 credits. If Claude fanned out automatically from a broken first segment, about 750 credits would be burned without need. Auto mode, which reduces friction for low-cost reversible work, does not compress this gate, since the multiplier from segment 1 to segment N is the same however patient the user is.